One early question when troubleshooting a Zoom Phone integration is which identifiers the developer has on hand for the call. There are four to ask about:

- `call_id`
- `call_history_uuid`
- `call_element_id`
- the recording ID

They are grouped as "Correlation IDs available", the last of the ask-first routing questions in the phone reference of the Zoom plugin, a partner-built Claude plugin in anthropics/knowledge-work-plugins.